Running several analyses at once while steering Claude's thought process is possible for a finance team that grants Claude access to a chosen desktop folder. Inside that folder Claude reads existing files, edits them, and creates new ones. This way of working in the Claude desktop app is called Cowork. On February 5, 2026, Anthropic offered it on every paid Claude plan as a desktop-only research preview in beta. Mac came first, and Windows was described as coming soon.